An on-call engineer at a translation service gets paged whenever a job ends, including jobs that delivered perfectly good subtitles. The alert rule treats the final state as a crash. In Claude Managed Agents, the session status `terminated` means the session has ended and is in an irreversible, unusable state. A session reaches it either on completion or because of an unrecoverable error, so the status does not by itself mean failure. Fetching the session, a resource under `/v1/sessions`, tells the two cases apart. The engineer changes the rule so that it fetches each terminated session first and pages only for the error case. In both cases the session cannot be used again, so further work on those subtitles needs a new session.